**Claude TypeScript SDK, structured outputs. I've already tuned my JSON schema by hand. How do I stop the helper from touching it?**

Give `jsonSchemaOutputFormat()` a second argument, `{ transform: false }`, and the schema goes to the API unchanged:

```typescript
import { jsonSchemaOutputFormat } from "@anthropic-ai/sdk/helpers/json-schema";

const format = jsonSchemaOutputFormat(
  {
    type: "object",
    properties: { sku: { type: "string" } },
    required: ["sku"],
    additionalProperties: false
  } as const,
  { transform: false }
);
```

Leave that option out and you get the default, in which the helper transforms your schema the same way `zodOutputFormat()`, the Zod-based helper, does. A schema that you send as written has to meet the API's requirements already: `additionalProperties` set to `false` on every object, no unsupported features (those return a 400 error), and no keywords from outside JSON Schema, such as OpenAPI's `nullable`.